Get Bundle Domain, the Claude API's beta Claude Tag endpoint for retrieving one network rule of a Bundle, lists four error codes. Every one of them comes with HTTP status 403:

- `api_key_scope_missing`
- `claude_tag_writes_not_enabled`
- `compliance_configuration_restricted`
- `organization_level_scoped_api_key_required`

Each code is found at `error.details.error_code` in the response body. The API's general HTTP errors are possible as well.